**Q: A teammate says the folders in the Zoom Rooms background image library use different scopes from the images inside them. True?**

Your teammate is right. According to the Zoom plugin's granular OAuth scopes reference in anthropics/knowledge-work-plugins, Zoom Rooms Background Image Library Folders use the resource `background_library_folder`, separate from the `background_library_content` resource used for library content. The folder scopes are:

```
zoom_rooms:read:background_library_folder:admin
zoom_rooms:write:background_library_folder:admin
zoom_rooms:update:background_library_folder:admin
zoom_rooms:delete:background_library_folder:admin
```

The `read` scope serves both getting a folder and listing folders, `write` is for adding a folder, `update` is for updating one and `delete` is for deleting one.